Dev, a freelance game developer, keeps his projects in a folder whose name has a space in it. Before sharing a Claude Code plugin, he wonders whether he must wrap every path in quotation marks so its commands do not break on machines set up like his.

According to the command-development reference in Anthropic's plugin-dev plugin, no special quoting is needed for paths with spaces in Claude Code plugin commands. It gives two reasons: bash commands automatically handle spaces, and file references work with spaces in paths. On that guidance, Dev can write both kinds of line unquoted, using `${CLAUDE_PLUGIN_ROOT}`, the variable that resolves to the plugin directory's absolute path:

```markdown
Run analysis: !`node ${CLAUDE_PLUGIN_ROOT}/scripts/analyze.js`

Read template: @${CLAUDE_PLUGIN_ROOT}/templates/report.md
```

The first line is bash execution with the `!` prefix, and the second is a file reference with `@`.